**Does turning on sshHostProgramsPreinstalled clean up home directories?**

*I assumed Claude Desktop would delete its uploaded SSH programs once we switched to preinstalled ones. The key is on, but the files are still in users' homes. Did the rollout fail?*

Leftover files don't indicate a failure. Claude Desktop doesn't remove the copies of the remote server and Claude Code that it placed in `~/.claude/remote/srv/` and `~/.claude/remote/ccd-cli/` before `sshHostProgramsPreinstalled` was turned on, so they stay until someone deletes them. To verify the rollout, check each device's `ssh.log` for `two programs preinstalled on SSH hosts`. For cleanup, wait until every device that connects to the host has the key on and no work runs from the copies. Each SSH user then removes their own; don't do it as root.